The agents portfolio-analyst and social-ads-analyst are both included in Windsor.ai for Social Ads, a Claude marketplace plugin. The portfolio-analyst agent runs the same Windsor.ai review across many accounts at once, meaning every client of an agency or every brand, site, location or market of one business, and returns one row per client or brand with flags. The social-ads-analyst agent is a paid social analyst for one business or one client, meant for multi-step performance work.